The revocation request and the unlink endpoint are the two back-end routes for unlinking a Linked billing customer in the Claude Platform OAuth beta.

| Detail | Revocation request | Unlink endpoint |
| --- | --- | --- |
| Host | `auth.claude.com` | `api.anthropic.com` |
| Authentication | Your app's client authentication | Your operator service account |
| Beta header | None | `user-profiles-search-2026-08-30` |
| What it ends | One connection, or every connection of your app on a profile | Every connection of your app on a profile |